The space above or below the iOS Lock Screen clock can display a widget that Claude built. Touch and hold the Lock Screen, tap "Customize," tap that space, select "Claude," and add the item named "Widgets." A tap on the newly placed item lets the user pick which widget appears there. Some widgets come without a Lock Screen version, in which case Claude can add one on request. This works with custom widgets in Claude for iOS, a beta feature for Pro, Max, and Ultra subscribers.